**Confirming access on a Team or Enterprise plan**

When a member of a Team or Enterprise organization is unsure whether they can use chat and Claude Cowork in a single conversation, the person to contact is one of the organization's Owners. The question to put to that Owner is whether **Chat and Cowork unified** is turned on for the member, since the unified Claude experience is available on those plans only where it is.